**Q: We've been treating our Priority Tier capacity as an org-wide pool for any Claude model. We committed on Claude Opus 4.7 and want to send some traffic to Claude Opus 4.8. Same pool, right?**

Don't assume so. On the Claude API, a Priority Tier commitment (reserved input and output tokens per minute for prioritized requests) names one specific model version. Yours names Claude Opus 4.7. Claude Opus 4.8 supports service tiers too, but it is a different version from the one you committed to.

You can check what happens per request. The Messages API response reports the assigned tier in `usage.service_tier`, with `"priority"` for Priority Tier. Headers such as `anthropic-priority-input-tokens-limit` appear when you send `service_tier="auto"` to a model that has a commitment, so their presence shows that the request was eligible.